If a skill's load-time shell command is blocked in Claude Code and neither you nor Claude is shown why, Remote Control may be connected: in that state the hook keeps blocking, and the debug log is where to find the reason. The hook supplies its reason in one of three places, namely stderr for exit 2, `permissionDecisionReason` alongside `permissionDecision`, or `reason` alongside a top-level `decision`:

```json
{ "decision": "block", "reason": "Command not allowed while a skill loads" }
```

These rules apply to `PreSkillShellCommand` hooks, which require v2.1.332 or later.